**Consistent reference docs for undocumented code**

A technical writer has inherited dozens of code files with no reference material, and she wants each one described under the same headings. In Claude Code she can save that request as a slash command, a Markdown file holding a reusable prompt. The command-development skill in Anthropic's plugin-dev plugin supplies a template called the "Documentation Pattern".

The command takes `argument-hint: [source-file]` and refers to the file as `@$1`. Here `$1` is the first argument, and the `@` prefix includes that file's contents in the command. Claude is asked for five things: function and class descriptions, parameter documentation, return value descriptions, usage examples, and edge cases and errors.

```markdown
---
description: Generate documentation for file
argument-hint: [source-file]
---

Generate comprehensive documentation for @$1 including:

- Function/class descriptions
- Parameter documentation
- Return value descriptions
- Usage examples
- Edge cases and errors
```

She invokes it once per file, passing the path as the argument.